**Scheduled tasks in the automatic copy: state and model**

Scheduled tasks copied by the automatic import of earlier third-party sessions in Claude Desktop on 3P keep their on or off state. There is one exception: if you had already created a scheduled task under the new configuration, your earlier tasks in the same tab, Claude or Code, can arrive turned off. Turn on the ones you still need. Every copied task comes in set to **Default model**, so choose its model again.